The `POST /mcp` handler in the mcp-builder skill's Node/TypeScript guide (anthropics/skills, for projects already on v1 of `@modelcontextprotocol/sdk`) does three things after creating its per-request Streamable HTTP transport. First it registers a `close` listener on the Express response that closes the transport. Next it connects the MCP server to the transport. Last it passes the request, the response and the parsed body to `transport.handleRequest()`.

```typescript
res.on('close', () => transport.close());

await server.connect(transport);
await transport.handleRequest(req, res, req.body);
```